# Risk register for a platform offering EFS on Amazon Bedrock

This register covers a company that serves Claude to end customers through Amazon Bedrock with Enterprise Frontier Safeguards (EFS). Under EFS, retained prompts and responses go to a customer-controlled bucket with a KMS key, and each end customer has a Bedrock project linked to a user profile.

**R1. Key or bucket unavailable.** If access isn't restored within 24 hours, the end customers who use that bucket and key can lose access to the models that EFS covers. The impact reaches all of them, so record which projects share storage.

**R2. Unanswered Safety Cases.** These Cases report possible misuse found by automated review. When they go unanswered and Anthropic can't reach the platform, the end customer might lose access to the covered models. The route to ask for it back is the platform's Anthropic account team.

**R3. Unnoticed change in approval.** The control is to track the approval status of every end customer.

**R4. Stale eligibility list.** Anthropic's eligibility list shows who qualifies for EFS. New end customers are checked against the newest list.

**R5. Needless or frequent profile changes.** An end customer who has a user profile and keeps it gets that profile marked as eligible, and no new one is created. A profile shouldn't change. If it must, don't change it more than once in any 30-day period. The cost is a full repeat of onboarding with a new profile and a new project, because a linked project can't move to another profile.

**R6. Onboarding delay.** Saving the bucket and key with `aws bedrock put-project-data-retention-storage` can return `ConflictException`. Anthropic's approval is then still on its way to AWS, and the response is to retry in a few minutes.